A bookkeeper's nephew built her a skill for matching receipts against bank statements. Proud of the internals, he summarized it as a two-pass fuzzy matcher with date normalization. When she asks her agent, "Help me find which expenses are missing receipts," the skill stays unused.

The summary describes machinery that she never mentions. An Agent Skills `description`, the frontmatter field in `SKILL.md`, should center on user intent, meaning what the person is trying to achieve, and leave the skill's internal mechanics aside. The agent compares the description with what the user asked for, and her request is about missing receipts. A better version would read along the lines of "Use this skill when the user wants to match receipts to bank transactions or find expenses that lack a receipt."